A photo-archive tool lets an agent request thumbnails, which come from a slow synchronous function. Its approval step waits on a keyboard prompt. The developer is moving both into an async program and wonders whether they can be called as they are.

They cannot be called directly. With the async session tool runner for Claude Managed Agents (`client.beta.sessions.events.tool_runner` in the Anthropic Python SDK), the runner executes custom tool calls beside the developer's own event loop. Neither the approval function nor an async tool should block. Blocking work goes through `asyncio.to_thread`:

```python
import asyncio

from anthropic import beta_async_tool

@beta_async_tool
async def make_thumbnail(path: str) -> str:
    return await asyncio.to_thread(resize_image, path)
```

Here `resize_image` is the developer's synchronous function. The keyboard prompt gets the same treatment, for example `await asyncio.to_thread(input, "Allow this call? ")` inside an async approval function.